The principal has asked a high school librarian to run a session on AI for the faculty at the next professional development day. So far he has a blank slide deck and a few notes from his own experiments, and he isn't sure how to turn them into a workshop.

He doesn't need to build the session from scratch. The Claude Academy course "AI Fluency for pK-12 Train the Trainer" prepares pK–12 educators to lead AI fluency training for their colleagues. It equips them with a ready-to-run workshop kit grounded in the 4D Framework, while staying true to educators' mission and values. He can take the course from the Claude for K-12 collection on Claude Academy and then use the kit to lead the faculty session.